**Worked example: three requests about Unbounce Classic pages**

Consider a marketer who has added the Unbounce Landing Page Builder plugin to Claude and who works with Classic Unbounce landing pages. Over one afternoon she makes three requests, and each corresponds to a different skill in the plugin.

*First request: "Make this page responsive."* The page in question is an imported Unbounce Classic page variant whose layout is absolutely positioned. The mcp-modernize skill is meant for this wording, as it is for a request to modernize a page. Its job is a rewrite: the variant comes out as clean responsive HTML, and the work goes through Unbounce MCP.

*Second request: "Build a new Classic landing page from this HTML, CSS and JavaScript."* The task here is authoring, which belongs to mcp-page-authoring. This skill supplies best practices for authoring a Classic Unbounce landing page from HTML/CSS/JS through Unbounce MCP, and it names three tools:

- `create_page_from_html`
- `create_variant_from_html`
- `update_variant_from_html`

*Third request: "Tell the team I hit a bug in one of these tools."* A bug report about the Unbounce MCP tools is handled by mcp-feedback, which passes it to the team through `submit_feedback` without any copy/paste.

The first two requests both involve Classic pages and HTML, yet they begin from different places. The mcp-modernize skill starts with an imported, absolutely-positioned variant that already exists in Unbounce, whereas mcp-page-authoring starts with HTML/CSS/JS.